At a property management firm, the tenant assistant runs only in production, and nobody has ever written down what a good answer looks like. The engineering manager wants to simplify its subagents and asks whether the lack of tests blocks the project.

With the single agent loop kit (anthropics/single-agent-loop-kit), having no eval is fine, because the baseline step builds one with the user. Two things can come only from her team, though. One is a way to run the system on a test request outside production. The other is someone who can say what a correct outcome is for the common requests. The kit's README says that if either is missing, it should be sorted out first, and gives the reason: "Without a score, a migration is a matter of opinion." Her first job is therefore a way to run test requests outside production.